**Q: I assume the prompt for Anthropic's weekly sales digest has lived in a GitHub repo from day one?**

It did not start there. Adam Ward, the Anthropic field marketer who built the personalized Monday digest for sales reps with Claude Code, says his team began with a shared Google Doc and moved to GitHub once more people needed to edit it. As of his August 24, 2026 article, the prompt is a markdown file, and his colleagues run it for their own segments. Ward mentions the setup while recommending that each instruction document be written in plain language and versioned.